The docker-memory demo lives at `managed-agents/self-hosted-sandboxes/docker-memory` in Anthropic's claude-quickstarts repository. It runs managed-agent sessions on your own hardware and gives them a memory store that persists across sessions. A host machine uses the `ant` CLI to poll a self-hosted environment, which acts as a work queue of sessions, and it starts one Docker container for each session that it claims.